**Where do the per-parameter results of the parametric check end up in Claude for Manufacturing, and what are the categories?**

They are recorded on the `parametric_check` block. The design-space-explore skill in Anthropic's Claude for Manufacturing plugin tests, before generating variants, whether each parameter the engineer named really drives geometry in the CAD model, meaning that changing it regenerates dependent features. Each result then goes into one of two categories. `driving_parameters` holds the parameters confirmed to drive geometry. `requested_not_driving` holds the parameters the engineer asked for that turned out not to be driving anything. Recording the result is the third step for each parameter, after confirming that it exists and testing that it regenerates geometry.